**`minimumVersion` in Claude Code**

`minimumVersion` is a Claude Code settings key that places a floor under updates. Once it is set, neither background auto-updates nor the `claude update` command will install a version lower than the one it names. Its reach ends at updates: it has no say over whether an older Claude Code can launch. An organization that wants Claude Code to refuse to start below a version also sets `requiredMinimumVersion`, a separate key that works only in managed settings.